**Q: I'm new to managing a team, and I'd like to run a regular standup plus the occasional quiz for fun. Am I right that the Polly plugin for Claude handles both, or is it just for simple polls?**

You're right, it handles both. The Claude marketplace listing for Polly says the plugin can create polls, surveys, quizzes and team check-ins, so quizzes are one of the four formats it names for creation. For repeating activities, the listing says Polly can run recurring standups and pulse workflows. It also lists support for Q&A and interactive team participation. Polls are therefore only one of several formats that the plugin offers inside Claude.